An associate inherits a half-finished project from a colleague who moved desks. He must work out which files he needs before the final Word write-up on the company can be put together.

In the initiating-coverage skill from Anthropic's anthropics/financial-services repository, that final step is Task 5, Report Assembly. It writes and assembles the DOCX equity research initiation report, meaning the first-time coverage report on a company. It takes four inputs. Task 1 supplies the company research document of 6-8K words. Task 2 supplies the Excel financial model with all 6 tabs. Task 3 supplies the valuation analysis, including the price target and recommendation. Task 4 supplies a zip file of 25-35 PNG/JPG charts with a chart index inside. Task 5 cannot be completed without all previous work products, so the associate should locate each one first.